On Friday, a conference-speaker database queued 50,000 requests, each asking Claude to search the web for one person's recent talks. Smaller text-only jobs had always finished quickly. This one is dragging, and the on-call developer is drafting a script to resubmit the slow parts.

No script is needed. In the Message Batches API, the batch worker throttles the `web_search` server tool for each organization. A batch processes requests with high concurrency, and the throttle keeps that concurrency from exhausting the organization's web-search rate limit. When a request is throttled, the batch retries it automatically, leaving the developer nothing to handle.

The visible effect is time: very large batches that use web search might take longer to complete. The developer can keep polling the batch's `processing_status` until it changes from `in_progress` to `ended`, then read the results.